The admin panel of a wedding-planning platform shows a confirmation card after staff change a Claude workspace's caps. Its developer notices that an input-token cap she just cleared is absent from the reply and suspects a bug.

That is the expected shape. When the Rate Limits API sets workspace limits through `POST /v1/organizations/workspaces/{workspace_id}/rate_limits/{rate_limit_id}`, it answers with the group's entry, of type `workspace_rate_limit`, structured like one item of the workspace list endpoint's `data`. The entry's `limits` array holds the overrides, the workspace's own values, that exist on the group once the change is made. A limiter type that was cleared is simply not listed. If the last override was removed, the array is empty:

```json
"limits": []
```

The card should handle that case. This Admin API operation isn't available on Claude Platform on AWS.